# How to protect session data before upgrading self-hosted Claude Managed Agents on Kubernetes

Some of the work in upgrading self-hosted Claude Managed Agents to 0.20.0 must happen while the old release is still serving. These steps apply to Kubernetes deployments and depend on your starting release.

**1. Turn off retention cleanup (0.17.0 or earlier).** When `dispatcher.retentionDays` is greater than `0`, these releases can delete files that a session still needs. Set it to `0`, and roll the change out to the old release before upgrading. If Argo CD or a similar tool manages your deployment, make the change through that tool. Where an agent has been paused, leave the value at `0` until that agent's sessions have run again.

**2. Copy workspace files (0.16.0 or earlier).** The upgrade can permanently remove the `/workspace` volumes belonging to sessions that were deleted, or that were lost in a restore. Copy out whatever you need before you stop the old release.

**3. Wait for open outcomes (0.16.0 or earlier).** Later releases don't offer outcomes, the tasks that clients define with a `user.define_outcome` event. An outcome still open at upgrade time never receives a verdict, so let each one finish. Afterward, that event gets a `400` error, and clients should put the task in a `user.message`.

**4. Keep MCP results small enough for a rollback (0.16.0 or earlier).** If agents use MCP servers, set `mcp.max_result_bytes` to `102400`. That value preserves the earlier 100 KiB cap on a stored result. It matters because a bigger result can permanently end its session after you roll back. Drop the setting only when two things are true: you're sure that you'll keep 0.20.0, and your servers have memory for results of up to 8 MiB.

Steps 3 and 4 also apply to Docker Compose deployments.